**Q: If I just want to find and pull up BWG's research from inside Claude, and don't care about events, which parts of the BWG Global Research plugin matter?**

Four of the BWG Global Research plugin's nine tools handle search and retrieval. Two are search tools, `bwg_search_documents` and `bwg_search_shared_custom_library`, and two are fetch tools, `fetch` and `fetch_shared_custom_library`. The phrase `shared_custom_library` shows up in one tool of each kind. Note that the fetch tools carry no `bwg_` prefix. BWG's Claude Marketplace listing says that searching its Library is based on subscription entitlements. The other five tools in the plugin deal with event registration and the research schedule.